HIPAA readiness is the Claude API arrangement for organizations that handle protected health information (PHI). With a signed Business Associate Agreement (BAA) and a HIPAA-enabled organization, you can use supported API features to process PHI while supporting your organization's HIPAA compliance. Setup can be done directly from the Claude Console, where eligible organizations review the BAA, execute it, and enable HIPAA readiness.